**Reading webpages and changing records with different agents**

Text on a webpage can tell an agent to use a powerful tool it holds. In Claude Managed Agents (beta), one remedy divides a multiagent session among three agents. A fetcher reads the web and returns short results in the format its system prompt sets. A writer, without web tools, changes files or records and runs commands. A lead with no built-in tools names both in `predefined_agents` under `subagents` and assigns their tasks. This is the lead/fetcher/writer split. A Python tool list for the fetcher enables only the two web tools:

```python
tools = [
    {
        "type": "agent_toolset_20260401",
        "default_config": {
            "enabled": False,
            "permission_policy": {"type": "always_ask"},
        },
        "configs": [
            {
                "name": "web_fetch",
                "enabled": True,
                "allowed_domains": ["help.example.com"],
                "permission_policy": {"type": "auto"},
            },
            {
                "name": "web_search",
                "enabled": True,
                "allowed_domains": ["help.example.com"],
                "permission_policy": {"type": "auto"},
            },
        ],
    },
]
```